A systems administrator at a shipping company serves Claude Desktop's settings from an internal web server, a setup called bootstrap remote configuration. The server now demands an authentication header on each request, and she needs the app to send one when it asks for its settings.

Claude Desktop v1.32885.1 (2026-08-18) added two managed configuration keys for this. `bootstrapHeaders` is an `object` of bootstrap request headers, and `bootstrapHeadersHelper` is a `string` for a bootstrap headers helper script. Those are the MDM names for plist or registry deployment. In JSON they become `headers` and `headersHelper` under `bootstrap`:

```json
{
  "bootstrap": {
    "headers": "<object>",
    "headersHelper": "<string>"
  }
}
```

She should write the headers as a JSON object such as `{"Name": "value"}`. Version 1.40609.0 (2026-08-27) deprecated string and list forms, accepting them only until October 7, 2026.